**Async tools in the Messages API**

Async tools are a Claude Messages API feature for tool calls that take a long time. The application answers the slow tool call right away, Claude keeps working, and the application sends the tool's result when it is ready. For example, if a developer's tool starts a lengthy report job, Claude can continue its work while the job runs and receive the report afterward.